# True or False: Five Claims About `ant` Credentials

Test these statements about `ant`, Anthropic's CLI for the Claude API. A profile here means the login that `ant auth login` stores.

**1. "Exporting `AWS_REGION` is enough to send `ant` to Claude Platform on AWS."**
False. The variable alone selects nothing. `ant` (1.42.0 or later) chooses AWS when it receives the AWS workspace ID, the `--aws-region` flag or an AWS API key.

**2. "`ant auth login` can't be used on a remote host that lacks a browser."**
False. Add `--no-browser`. The command prints the authorize URL and accepts the code in the terminal.

**3. "Claude Code and the Claude Agent SDK always use the profile that `ant` would use."**
False as an absolute. They honor the same profile resolution, except when `CLAUDE_CONFIG_DIR` is set and the directory it names contains a profile of its own. Such a profile is called `claude-code-` followed by eight characters.

**4. "For Claude Models on Google Cloud (Anthropic managed), you start with `ant auth login`."**
False. That login doesn't apply there. Set `ANTHROPIC_GOOGLE_CLOUD_PROJECT` and `ANTHROPIC_GOOGLE_CLOUD_WORKSPACE_ID`, or pass `--google-cloud-project` and `--google-cloud-workspace-id`. Keep in mind that other credentials can outrank these values.

**5. "Claude Code's Bash sandbox can cost you your `ant` login."**
True. With the sandbox on, an `ant` call inside it is unable to save a renewed OAuth token, and a fresh sign-in may follow. When the `expires` time shown by `ant auth status` is in the past, the user should first type `! ant models list`, since the `!` prefix runs that command outside the sandbox.